**Q: I assumed `--continue` in Claude Code would attach to my background session while it's still working. It didn't. Bug?**

That is expected behavior. On Claude Code v2.1.257 or later, `--continue` opens a background session only once that session has finished. A background session that is still running is not opened by `--continue`.

So a command like this can pick up a completed background session as the conversation to continue, but not one in progress:

```bash
claude -p "Generate a summary of all issues found" --continue
```

Here `-p` runs Claude Code non-interactively, and `--continue` asks for the most recent conversation. If the background session is the one you want, let it finish before running the command. Also check which version you have installed, since this handling of finished background sessions applies from v2.1.257 onward.